A protein purification scientist worries about two surprises at the bench: a designed binder that holds its shape only when its target is present, and one that sticks to itself. Anthropic's binder-gauntlet skill has a computational check for each.

Check A2, the monomer refold, folds the binder alone with no target. It requires high pLDDT, the predictor's confidence score, at > 80, and an RMSD to the designed monomer of ≲ 1–2 Å. The skill notes that ≤ 3.5 Å bound-vs-unbound is BindCraft's filter. Designs that fold on binding are flagged explicitly.

Check A8, self-association, co-folds two copies of each binder. A confident homodimer is a flag, especially one that buries the binding face. The skill's reason is that designed binders have turned out dimeric by SEC-MALS.